**Q: I came across "CrowdStrike Falcon Fusion" in the Claude marketplace. What is it?**

CrowdStrike Falcon Fusion is a plugin, listed at claude.com/marketplace/plugins/crowdstrike-falcon-fusion, that gives Claude skills for authoring, deploying and executing Falcon Fusion workflows. Its listing names what comes with it: live action discovery, YAML authoring with schema validation, workflow import and release, execution monitoring, and Falcon Next-Gen SIEM lookup files. Taken together, those features reach from finding the actions a workflow needs and writing the workflow's YAML through to releasing it and monitoring how it runs.